By default, reading a Bundle's Bundle Targets (its Slack channel and Slack workspace attachments) with the public beta Anthropic Terraform provider fetches every item. A value of 0 for the limit also means that all items are fetched, not that none are. To cap the count on the `anthropic_beta_claude_tag_bundle_targets` data source, give the desired maximum as a Number in the optional argument `max_items`.

```hcl
data "anthropic_beta_claude_tag_bundle_targets" "capped" {
  bundle_id = "capp_..."
  max_items = 5 # 0 or unset fetches all items
}
```